**Questions and answers on "Designing multi-agent systems: when to split, when to sandbox, what to ship"**

*What outcome does this Code with Claude session report?*

Its description on claude.com says that signups doubled in the time since shipping. The thing shipped was a feature that has Claude produce branded documentation sites.

*What does a user supply, and what comes back?*

The user either pastes a URL or connects a repository on GitHub. In return, the user receives a documentation site that Claude has generated and that is fully branded.

*Is one agent responsible for the whole job?*

No. The session describes a multi-agent architecture, meaning that the work is shared among several AI agents. One stated principle is to "separate understanding agents from writing agents", so comprehension and writing are assigned to different agents.

*Where do the agents run, and with what?*

They are sandboxed, which means that they operate inside an isolated environment, and they have unix tools, the command-line utilities of Unix-style systems.

*What else does the design depend on?*

Clean context windows are the remaining element. The context window is the material that a model can see at a given moment while working, and the architecture keeps those windows clean.

*How can the session be summarized from input to result?*

A GitHub repo or a pasted URL goes in. A system built on clean context windows, sandboxed agents carrying unix tools, and distinct understanding and writing agents handles the work. A fully branded documentation site generated by Claude comes out. By the account in the session's listing, signups had doubled since that capability shipped.